**Compliance API and comments hidden by data-handling settings**

The Compliance API does not let an organization read an attestation comment that the Security posture page in claude.ai hides. Such comments exist because data-handling settings stop some organizations from saving comments, while a comment saved before the settings applied stays stored with its attestation. The other two routes are closed as well: nobody in the organization can read the comment on the page itself or in the report downloaded from the page.